**Session threads have their own streams and API calls. Does that give them a separate HIPAA status from the rest of Managed Agents?**

It doesn't. Claude Managed Agents (beta) is not eligible for HIPAA, and that applies to all of its sub-features. Session threads, the threads in which each agent of a multiagent session works, are one of those sub-features and share the same status.

The Managed Agents data-handling status applies to three endpoints:

- `/v1/agents`
- `/v1/sessions`
- `/v1/environments`

Zero data retention (ZDR) is a separate item. Managed Agents isn't eligible for it either, except for self-hosted Managed Agents under Legacy ZDR, and that exception concerns ZDR only.